"Where do my test cases go?" asked a prompt engineer at a furniture retailer in July 2026. He had tuned product-description prompts at platform.claude.com/workbench and relied on the saved prompts, variables and evals stored there.

They did not carry over. On July 17, 2026, Anthropic announced that the legacy Workbench in the Claude Console was being sunset, with access ending on August 17, 2026. The updated Workbench, at platform.claude.com/playground, did not support saved prompts, variables or evals.

The way to keep his work was to export it. Data could be exported from the banner and under **Organizational Settings**, and he needed to do so before access ended on August 17. On August 18, 2026, Workbench became playground, which supports every Messages API parameter and shows the full SDK request and API response for each run.